On an old Linux workstation, a plugin author has a version control tool that came with the system years ago and has never been upgraded. He plans to run `claude plugin eval` and later send his local repository up to a cloud session, and he wants to know whether the aging tool will get in the way.

Git is optional for Claude Code, but two features set a minimum version. If git is installed, `claude plugin eval` requires git 2.31 or later. Uploading a local repository to a cloud session from macOS, Linux or WSL also needs git 2.31 or later. He can see what he has with one command:

```bash
git --version
```

A result below 2.31 means that he should upgrade git before using either feature.